**Permission map: three scopes behind one EFS Cloud Storage bucket**

Permissions for customer-owned storage on Google Cloud Storage, part of Enterprise Frontier Safeguards (EFS, in beta), come from three separate places. The table sorts them by where each one is held.

| Scope | What is needed | Notes |
|---|---|---|
| Claude Console | Organization Admin | Gets the setup file and connects the bucket |
| Google Cloud project | Project Owner, or four narrower roles together | See the list below |
| Google Cloud organization | `roles/orgpolicy.policyAdmin` | For policy changes; not part of Project Owner |

**Console scope.** On Claude Models on Google Cloud (Anthropic managed), the Organization Admin is a person who has `roles/claude.admin` on the Google Cloud project whose organization will use the bucket.

**Project scope.** The alternative to Project Owner is the whole of this set:

- `roles/storage.admin`
- `roles/cloudkms.admin`
- `roles/iam.roleAdmin`
- `roles/serviceusage.serviceUsageAdmin`

Three of the four don't meet the requirement. An engineer with the storage, KMS and service usage roles but without `roles/iam.roleAdmin` still has a gap to close.

**Organization scope.** This one comes up earliest, because setup opens with a check of your Google Cloud organization policies. Creating and testing the bucket is the second part, and using it in a workspace is the third. A Project Owner has satisfied the project row of the table, but can't count on that role when a policy needs editing. That calls for `roles/orgpolicy.policyAdmin`, granted on the organization.